A wedding-seating planner's settings screen has toggles for everything, so its developer drafts one more: "use our own encryption key with Claude: on/off." The plan is to flip it per season.

That toggle can't be built on Claude Platform. With customer-managed encryption keys (CMEK), the key lives in your key management service (KMS) and is attached to a workspace, or added to the organization on Claude Enterprise. Attaching goes in one direction only, from Not attached to In use. Afterwards the key can't be removed or replaced, and the workspace or organization can neither switch to a different key nor return to having none.

The developer should therefore drop the toggle and settle which key to use before attaching it. Fresh key material within that same key remains possible through rotation in the KMS, which needs no action in Claude.